**Q: I read that Claude on Bedrock supports tool use, so I assumed I could switch on web search. Is that right?**

No, web search is one of the exceptions. On the `bedrock-mantle` endpoint of Claude in Amazon Bedrock, tool use is supported, and that includes the Bash tool, the Browser use tool, the Computer use tool, the Memory tool and the Text editor tool.

The server-side tools are what's missing. There are four of them that `bedrock-mantle` doesn't offer: code execution, web search, web fetch and advisor. An application built around the Bash or Text editor tool can use that endpoint, while one that depends on web search or code execution cannot get those tools there.